**Q: We've logged about two hundred cases where Claude summarized a contract poorly. What does each training example need to contain?**

Each one should carry two things: the original legal document and your corrected summary of it. Your log is the right starting point, because a dataset for fine-tuning Claude on legal summarization is compiled from exactly those problematic examples. The log alone only records what went wrong, so go through the cases, retrieve the source contract, and write the summary as it should have read. Placing the document alongside the correction is how Claude learns the behavior you want. Once curated, the dataset is used to retrain the model, which is currently possible only through Amazon Bedrock.